Marisa runs IT for a regional logistics company that uses Claude Enterprise. Before a quarterly leadership meeting, she wants a quick answer to a simple question: how are our security settings configured right now? Clicking through separate settings screens and taking notes is not how she wants to spend the afternoon.

Security Center answers this. Anthropic announced in the Claude changelog that Security Center became generally available on Claude Enterprise. It lets an organization see where its security settings stand on one page. The changelog's example image shows an Organization settings page with a user inventory and 13 of 16 security controls passed.

Marisa is an Owner of her organization, so she signs in to Claude on the web, goes to Organization settings > Security posture, and reads the state of her organization's settings there.